**Q: I'm new to this. When Claude "uses a tool," does it run my code itself and come back with the answer?**

No, your server runs the code. Standard tool use with Claude goes through five steps:

1. You send Claude a question along with the available tool schemas, which describe the functionality you are exposing.
2. Claude analyzes the request and decides it needs to use a tool.
3. Claude responds with a tool use request containing the tool name and the required inputs.
4. Your server executes the tool function.
5. You send the tool result back to Claude.

Claude's part is deciding and asking, in steps 2 and 3. Executing the function and passing its result back are the developer's job.